**Responding to @claude mentions, or doing nothing, in Claude Code Action v1.0**

Leaving out the `prompt` input gives a Claude Code Action v1.0 workflow two possible outcomes. Without an @claude mention as well, the action does nothing, because it has neither trigger. With a mention, it responds and creates tracking comments that report its progress. This second behavior, waiting for and answering @claude mentions, is selected by automatic mode detection and is called interactive mode.